Kwame, a lawyer trying out a new review tool, opens his first draft memo and finds every citation marked `[verify]`. A note at the top records that the sources weren't verified, and he wonders whether something is broken.

Nothing is broken. The Product Counsel Plugin in Anthropic's claude-for-legal repository behaves this way when no research tool is connected. Its README advises connecting a research tool first, naming CourtListener, because the citation guardrails depend on it. Without one, every citation is tagged `[verify]`, and the reviewer note above each deliverable records the lack of verification.

The plugin's skills work either way, so Kwame can continue and check each citation himself. According to the README, a research tool just shifts verification work off the user's plate. If Kwame wants less of that manual checking, he should connect CourtListener.